The developer of a farm-equipment support chatbot is filling in the approval request that lets dealers pay for Claude usage. He doesn't know which permission to ask for, and his design also calls for a refresh token.

For Linked billing, a beta feature of the Claude API, the OAuth scope is `billing:attribution`. It goes in the `scope` field of the pushed authorization request that his back end posts to `auth.claude.com`. To receive a refresh token as well, he asks for two scopes separated by a space:

```python
"scope": "billing:attribution offline_access",
```

Requesting `offline_access` has a prerequisite: **Offline access** must be turned on for his app. Whether he needs a refresh token at all depends on how his back end bills, so he settles that first. If none is needed, `billing:attribution` alone is the scope to send.